The Windows shutdown sequence for a stdio MCP (Model Context Protocol) server in Claude Code has two steps. Claude Code first closes the server's stdin. If the local process is still running 300 milliseconds later, Claude Code ends the server's process tree. The sequence runs when Claude Code disconnects the server, for example as your session ends. macOS and Linux follow another sequence, built on `SIGINT`, `SIGTERM` and `SIGKILL`.